**Q: When I finish the corporate-legal setup interview, do I always have to sit through a tour of features?**

No. Once your practice profile (the config file holding your answers) is written, the cold-start-interview skill in Anthropic's claude-for-legal corporate-legal plugin instructs Claude to ask "Want to see what I can help with?" The list appears only if you say yes. It is meant to be specific, naming concrete tasks and their commands, so that a single offer solves two problems: not knowing what to do first and not knowing what the plugin can do. The skill also tells Claude to skip the step if you already named a concrete first task during the interview.